An IT administrator at a school is preparing lab computers for a programming course taught in C#. The machines have development kits of different ages, and he needs to know which ones must be updated before students add C# language support to Claude Code.

The plugin in question is csharp-lsp, the C# language server plugin for Claude Code from Anthropic's claude-plugins-official repository. It has one listed requirement: .NET SDK 6.0 or later. A machine with version 6.0 or a newer SDK meets it, and a machine with an older one does not. For those, the plugin's README links to the .NET SDK download page at https://dotnet.microsoft.com/download. The recommended next step is to install the csharp-ls language server with `dotnet tool install --global csharp-ls`.